**Sending `@username` literally through the `ant` CLI**

A value that begins with `@`, like `@username`, may be intended as ordinary text in a Claude API request, yet `ant` uses that character to reference files in stdin documents and structured flag values. Check how the string is quoted inside the YAML or JSON, ignoring any shell quoting around it. A double-quoted string, in either format, takes two backslashes: `"\\@username"`. Single-quoted or unquoted YAML takes one: `\@username`. This is the CLI's escape for a leading `@`.